**Unpacking tool input with `**` in Python**

Python's `**` unpacking syntax turns a dictionary into keyword arguments, and that is how the input from a Claude API tool use block is handed to a tool function. A tool use block is Claude's request for a tool call, and its `input` is a dictionary of arguments. For a function named `get_current_datetime` that expects keyword arguments, the call looks like this:

```python
tool_use = next(b for b in response.content if b.type == "tool_use")
get_current_datetime(**tool_use.input)
```

In one example run, the call returned the time string `"14:41:05"`.